**Delete sessions stored by Anthropic**

**Delete sessions stored by Anthropic** is the claude.ai option that asks Anthropic to delete its copies of Claude Code sessions run on your own computer with a claude.ai account. Find it by searching **Settings** on claude.ai, then select **Delete**. The action can also remove Remote Control sessions from claude.ai/code. If some are still listed there, or among archived sessions, delete them the same way as cloud sessions.